**How to audit a founder's workload with Claude Cowork**

Anthropic's Founder's Playbook, a guide to building an AI-native startup, describes the Launch stage as the period after the MVP when early traction has to become repeatable, sustainable growth. One goal of this stage is to build operational systems that free the founder for responsibilities nobody else can handle. The playbook says this depends on knowing exactly where the founder's attention is going, and it recommends three steps, each carried out with Claude Cowork.

**Step 1: Take inventory.** Run a structured audit of your current operational load. The audit should document:

- every recurring task
- every decision that lands on your desk
- every workflow that happens only because you personally remember to do it

**Step 2: Sort the inventory.** Have Claude Cowork place the items into three categories. The first holds work that can be automated entirely. The second holds work that needs a human, though not necessarily you. The third holds work that genuinely requires founder judgment.

**Step 3: Design the workflow logic.** Begin this step once the audit is complete. It applies to the automation candidates, and for these the playbook has Claude Cowork settle four questions:

1. What triggers each workflow?
2. What are the decision rules?
3. What does the output look like?
4. Where does the output go when it is done?

Each step uses the result of the one before it: the sorting works on the inventory, and the workflow design works on the items that the sorting marked for automation.